**Which effort choice wins when several are set in Claude Code**

With nothing configured, a Claude Code session reasons at the model's default effort. Settings override that default, either through a level saved for the model or through an `effortLevel` key. Launching with `--effort` beats settings. A level chosen during the session, for instance through `/effort`, the `/model` picker or `applyFlagSettings()`, beats the launch flag in turn. One source outranks all of these, so a pick in `/effort` doesn't win while it is set: the `CLAUDE_CODE_EFFORT_LEVEL` environment variable.